**Q: How do I point Claude at a folder on my computer in Cowork?**

Use the "Work in a folder" option. The steps are:

1. Download Claude Desktop.
2. Start a Cowork session.
3. Select **Work in a folder** in the chat bar.
4. Choose the folder that holds the files for the task.

Pick a folder that contains what Claude will need. For vendor onboarding, that means the vendor tracker, your contract templates and the vendor details. Claude then reaches those files through the Claude Desktop app while it's open, with nothing pasted into the chat, and the files it uses are processed on Anthropic's servers.